**Design note: where human approval fits in a browser agent**

Our agent uses the browser toolset (`browser_toolset_20260801`) from the Anthropic TypeScript SDK's beta helpers. Visited pages steer the model's actions and may try to reach internal services, take files from the host or trigger consequential actions. Human approval through the `confirm` option is one of seven safeguards that we require before leaving a throwaway profile. The others are a `urlPolicy`, request interception in the driver, egress rules, a `filePolicy` or a disabled `file_upload`, browser isolation, and treating page output as untrusted.

**What `confirm` knows.** It receives the member, its input and the tab's URL. It cannot tell what a click will do, so gating goes by member and by site. A person approves `javascript_exec` and `file_upload` on every site. On sites where purchases, messages or accepting terms are possible, a person also approves clicks, `type`, `key` and `form_input`.

```ts
import type { BetaConfirmContext } from '@anthropic-ai/sdk/helpers/beta/toolsets';

export async function confirm(ctx: BetaConfirmContext): Promise<boolean> {
  if (!['javascript_exec', 'file_upload'].includes(ctx.member)) return true;
  const escape = (ch: string) => `\\u{${ch.codePointAt(0)!.toString(16)}}`;
  const shown = (value: unknown) => JSON.stringify(value, null, 2).replace(/[^\n -~]/gu, escape);
  const page = ctx.tabURL ? shown(ctx.tabURL) : 'an unknown page';
  return askUser(`Allow ${ctx.member} on ${page}?\n${shown(ctx.input)}`);
}
```

This version covers the two always-gated members, and `askUser` is our own function for prompting a person.

**Uploads.** Through `file_upload`, the page being browsed can read files from the browser host. We pass a `filePolicy` whenever it is enabled and otherwise leave it off.

**Page output.** Titles, URLs, file names and downloads are never executed, saved as trusted or passed along unchecked. The URLs that `confirm` and the model receive are unredacted, including embedded credentials and `data:` bodies.